**Worked example: one query through the Claude reranker**

This trace follows the Python code in the Claude Cookbook guide "Retrieval augmented generation" (July 2, 2024). Reranking there means that Claude reorders documents found by vector search before they are used as context for an answer.

Suppose that a user asks how to specify an API key. Vector search supplies 20 candidates, indexed 0 to 19, and the pipeline wants 3. The string `prompt` holds the query and the candidates' summaries, and asks for the best indices. The Anthropic Python SDK `client` sends it:

```python
response = client.messages.create(
    model="claude-haiku-5-5",
    max_tokens=1024,
    messages=[{"role": "user", "content": prompt}],
    stop_sequences=["</relevant_indices>"],
)
```

Assume that the reply parses to the indices `[1, 4, 7]`. The code looks up those three results and scores them by position:

```python
for i, result in enumerate(reranked_results):
    result["relevance_score"] = 100 - i
```

- Candidate 1 is ranked first and scores 100.
- Candidate 4 is ranked second and scores 99.
- Candidate 7 is ranked third and scores 98.

The last step switches fields. `claude-haiku-5-5` ranked the candidates from their summaries, yet the context string built by the pipeline function `retrieve_advanced` is made from each winner's `chunk_heading` and `text`:

```python
chunk = result["metadata"]
new_context += (
    f"\n <document> \n {chunk['chunk_heading']}\n\n{chunk['text']} \n </document> \n"
)
```

The finished context holds three `<document>` blocks, for candidates 1, 4 and 7 in that order, and none of the summaries.